An editor's assistant built by Kofi runs a last quality check when the agent is about to finish. He configured failures to block, yet when the check crashed the agent finished anyway, and he suspects a bug.

This is expected behavior in the Claude Agent SDK. His check is a hook, a callback that runs on an agent event, registered under `Stop` with `onFailure: "block"` on its matcher. That option (TypeScript Agent SDK v0.3.317 or later; `on_failure="block"` in Python Agent SDK v0.2.177 or later) normally blocks an action when a callback throws, returns invalid output or returns nothing. Four events ignore it: `Stop`, `SubagentStop`, `TaskCompleted` and `TeammateIdle`. On these, the action goes ahead even when the callback fails. Kofi can't count on the option to hold the agent back on any of them.